**Q: We're a small team on the Team plan using Claude Code cloud sessions. Should we move them onto our own servers? It feels like the more serious setup.**

Probably not. Most teams are better served by Anthropic-hosted environments, because there is no infrastructure to run or maintain. Claude Code self-hosted environments (public beta on Team and Enterprise plans, off by default) exist for teams whose network, tooling, or compliance requirements call for keeping session execution on infrastructure they control.

If you do have such a requirement, budget for the operational work. Your team builds and maintains the image for the runner, which is the program that executes sessions on your hosts. You also operate the fleet of runners and control its network.